**Q: I assumed that running an "efficient" Claude Code session just means using as few tokens as possible. Is that what Anthropic recommends?**

No. Lydia Hallie addresses this in "Maximizing the value of your Claude Code sessions," an article Anthropic published on August 14, 2026, about how to run efficient sessions. Tokens are the units that Claude Code usage is billed in, and she argues that the total count is the wrong target. In her words: "Being efficient with tokens doesn't mean using fewer of them overall. It means making sure the ones you do use go towards the thing you actually asked for." The article then covers what decides the price of a token and what decides how many tokens a session sends.